A claim that closed without payment adds nothing to a policyholder's history when the desk_agent eval's assistant scores fraud, and the current claim is left out as well. What counts are the same policyholder's ledger rows marked "paid" with a loss date inside the 36 months ending on this date of loss. The fictional Acme Insurance manual in anthropics/claude-cookbooks calls this indicator prior claim frequency and defines its counting rule in step 9.9.